Some Claude organizations run with Zero Data Retention (ZDR), with customer-managed encryption keys (CMEK), or with Anthropic's HIPAA configuration for Claude Code and Cowork in local mode. None of these allows the organization to use Claude Tag, the product for tagging Claude in Slack. A company that has to keep such a configuration for its other Claude products should talk to its account team about holding the Slack pairing in a separate Claude organization.